A developer at a furniture retailer wants an AI agent to update the storefront and the order service in one job. Until now she has copied both codebases into a single throwaway repository so that the agent can see them together.

Claude Managed Agents (beta, header `managed-agents-2026-04-01`) removes the need for that copy. When you create a session, you can mount several GitHub repositories into its sandbox. The session's `resources` array (spelled `Resources` in the C# and Go SDKs) takes one entry per repository, each with `type` set to `"github_repository"`.

Every entry is self-contained. Its `url` names the repository, its `mount_path` sets the directory under `/workspace` to clone into, and its `authorization_token` is the GitHub token used to clone and push. For two repositories she writes two entries, for example mounted at `/workspace/storefront` and `/workspace/orders`, and the merged copy can be retired.